The `docket-watcher` managed agent in Anthropic's anthropics/claude-for-legal repository is deployed by exporting four environment variables and running a script:

```bash
export ANTHROPIC_API_KEY=sk-ant-...
export TRELLIS_MCP_URL=...
export COURTLISTENER_MCP_URL=...
export GDRIVE_MCP_URL=...
../../scripts/deploy-managed-agent.sh docket-watcher
```

`TRELLIS_MCP_URL` and `COURTLISTENER_MCP_URL` must point at the deployment's own endpoints, with whatever authentication the platform requires. `GDRIVE_MCP_URL`, or a substitute, points at wherever the team keeps its jurisdiction-rule tables.